A setup checklist at a newsroom-tools vendor reads: "1. Dedicate the workspace to the publisher. 2. Add the publisher's record." The operations analyst gets stuck on item 1, because the Claude Console shows no option to dedicate anything.

The checklist has its items backward. For a platform that offers Enterprise Frontier Safeguards (EFS) to its customers, the Console checkbox **Use this workspace exclusively for one of your customers** needs at least one user profile to exist. Until then, it doesn't appear.

The analyst should create the publisher's user profile first and then look for the checkbox again. If the **Add user profile** control is itself missing from the Console, the profile can be created with the API. When a profile exists and the checkbox is still absent, the vendor should ask its Anthropic account team.